Preparing a seminar on an anticoagulant, a pharmacology lecturer needs its structure, its targets, its interactions, and any trials. She normally loses an afternoon collecting this site by site.

The ToolUniverse integration lets Claude draw on several chemical and drug databases. PubChem has chemical structures and biological activities. DrugBank covers drugs and drug targets, and ChEMBL covers bioactive drug-like small molecules. ClinicalTrials.gov supplies clinical trial information. The FDA databases cover drug approval, prescribing information, adverse events, indications and contraindications, and drug interactions.

She installs the ToolUniverse desktop extension from inside the Claude Desktop App and asks Claude to assemble a profile of the drug from these databases. All of them are third-party resources: their owners hold the rights, and ToolUniverse bears no responsibility for their accuracy, completeness, or continued availability.